A copyright lawyer's approver for outgoing letters has changed, and she finds two files with the same name on her machine. An upgrade is coming and she does not want to lose her edits. In the `ip-legal` plugin of Anthropic's claude-for-legal repository, the file to change is the one the plugin reads user-specific configuration from:

```
~/.claude/plugins/config/claude-for-legal/ip-legal/CLAUDE.md
```

The command `/ip-legal:cold-start-interview` writes the populated practice profile to that path, and the path survives plugin updates. After setup, she edits that file directly whenever something changes. The other `CLAUDE.md`, the one that ships inside the plugin, is only a template and is replaced on every upgrade, so a change made there would not last.